Amara has written an async function meant to run whenever a user message heads to the model in her garden-advice agent, yet she has not told the SDK about it. In the Claude Agent SDK for Python, such a function is a hook, and registering it takes two steps.

```python
from claude_agent_sdk import HookMatcher, ClaudeAgentOptions

matcher = HookMatcher(matcher=None, hooks=[my_hook])

options = ClaudeAgentOptions(
    hooks={"UserPromptSubmit": [matcher]},
)
```

First she wraps the function in a `HookMatcher`, imported from `claude_agent_sdk`, with `matcher=None` and her function in the `hooks` list. Then she passes the matcher to the `hooks` field of `ClaudeAgentOptions`. That field is a dict whose key is the event name and whose value is a list of matchers. Her event is `UserPromptSubmit`, which fires when a user message is about to go to the model.